A web developer at a community theater has received a new design for the season's events page. The pale text worries him, and he wants to learn whether the layout creates barriers for visitors with disabilities before he starts building it.

What he is after is an accessibility audit, a check of a design for such barriers. The Design plugin for Claude includes accessibility audits among the uses on its Claude Marketplace listing. The example prompt given there is "Audit this page design for WCAG 2.1 AA compliance issues". That prompt names the standard to check against, WCAG 2.1 AA, and it refers to a page design, which is what the developer has in hand. Once he has added the Design plugin to Claude, he can apply the same wording to the events page.